**We issued a ZDR customer a new user profile ten days ago. Another one now?**

*A migration on our side makes it tempting to replace their Claude API user profile again this week.*

Not yet. When you offer zero data retention (ZDR), an end customer's user profile shouldn't change at all, and if it has to, it shouldn't change more than once in any 30-day period. Ten days after the last replacement is inside that window, so keep using the current profile.

If a replacement is still needed later, mark the new profile as eligible before you send its ID on requests. That means updating it with `efs_edc_20261119` set in `policy_attestations`, using the `platform-efs-attestation-2026-11-05` beta. Switch the ID in your requests only after that mark is in place.